`NO_HEARTBEAT` is a literal value for the `expected_last_heartbeat` query parameter of the Claude API's beta Record Heartbeat endpoint. A worker uses it on the first heartbeat to claim an unclaimed lease on a work item in a self-hosted sandbox environment. Each subsequent heartbeat must instead echo, exactly, the previous `last_heartbeat` value from the server. A first heartbeat looks like this:

```bash
curl "https://api.anthropic.com/v1/environments/$ENVIRONMENT_ID/work/$WORK_ID/heartbeat?expected_last_heartbeat=NO_HEARTBEAT" \
    -X POST \
    -H 'Content-Length: 0' \
    -H 'anthropic-version: 2026-10-21' \
    -H 'anthropic-beta: managed-agents-2026-04-01' \
    -H "Authorization: Bearer $ANTHROPIC_API_KEY"
```